**Finding contacts through Zoom's Team Chat endpoints**

Searching company contacts in Zoom uses GET `/contacts`, a path without the `/chat` prefix, and the operation ID is `searchCompanyContacts`. The user's contacts are listed by GET `/chat/users/me/contacts` (`getUserContacts`), and details for one contact come from GET `/chat/users/me/contacts/{identifier}` (`getUserContact`). This trio is the Contacts tag of the Zoom Team Chat API, as shown in the `team-chat.md` inventory that ships with the Zoom plugin in anthropics/knowledge-work-plugins.